# Code review: tool result handling for Managed Agents on Amazon Bedrock

The Python function under review processes parsed events from the beta Claude API's session event stream on Amazon Bedrock. `mark_finished` is the application's own helper.

```python
def handle(event):
    if event["type"] == "agent.tool_result":
        mark_finished(event)
```

**Blocking: only one of two result events is handled.** The result of a built-in tool call can arrive as `user.tool_result` or as `agent.tool_result`, and a client has to accept both. `agent.tool_result` is used when the service ran or ended the call itself, as with a memory tool call or a built-in tool call that was interrupted or denied. A call that goes to the sandbox normally gets `user.tool_result`, even when the sandbox does not start or stops answering. As written, those sandbox calls would never be marked finished. Suggested change:

```python
def handle(event):
    if event["type"] in ("user.tool_result", "agent.tool_result"):
        mark_finished(event)
```

Keep this branch read-only, because clients cannot send either event.

**Follow-up: custom tool calls closed by the server.** This application also runs custom tools, which the agent requests through `BetaManagedAgentsAgentCustomToolUseEvent`. The server can close such a call before the client answers it, and an interrupt is one example. A result for that event's id then shows up on the calling thread without the client having sent it. Please track pending custom tool calls by id and treat such a result as the end of the call: skip the tool if it has not started, stop it if it is running, and send nothing further for that id.